Printing a downloaded file's response to the console was enough for a first test, but a school's report card generator has to leave a real file on disk for teachers to open. With the Anthropic C# SDK, `client.Files.Download` returns a binary response, and two calls move its content where it belongs. `ReadAsStream()` exposes the content as a stream, and `CopyToAsync` copies it into a destination. That destination can be a file opened with `File.Open(path, FileMode.Create)` or any other .NET `Stream`.

```csharp
using System.IO;
using Anthropic;
using Anthropic.Models.Files;

AnthropicClient client = new();

FileDownloadParams parameters = new() { FileID = "file_011CNha8iCJcU1wXNR6q4V8w" };
var path = "/home/user/documents/report.pdf";

using var response = await client.Files.Download(parameters);
using var contentStream = await response.ReadAsStream();
using var fileStream = File.Open(path, FileMode.Create);
await contentStream.CopyToAsync(fileStream);
```